A freelance developer, Rafael, once built a client's app before testing it and had to start over. He wants each stage of his deployment to name the stage that follows.

The example deployment workflow in the command-development skill's `advanced-workflows.md` reference (plugin-dev plugin) orders its Claude Code slash commands as `/deploy-test`, then `/deploy-build`, then `/deploy-execute`. The testing command looks like this:

```markdown
---
description: Run deployment tests
allowed-tools: Read, Bash(npm:*)
---

Reading deployment state from `.claude/deployment-state.local.md`...

Running tests: !`npm test`

Updating state to 'tested'...

Tests complete. Run `/deploy-build` to continue.
```

It reads the state file that the initialization command saved earlier, runs `npm test` through the !` Bash syntax, and updates the state to 'tested'. Its last line points Rafael to `/deploy-build`, so testing comes before the build and the build comes before the deploy.